A procurement coordinator at a mid-sized architecture firm keeps a list of the add-ons that staff ask to use with Claude. For each one she records two things: who built it, and whether its listing carries any mark from Anthropic. A project manager has just asked for the tool that turns reports into PDFs, and she needs to fill in its row.

The tool is FeatPaper, a plugin listed in the Claude marketplace at claude.com/marketplace/plugins/featpaper. Its listing answers both of her questions. The maker line reads "Made by FeatPaper", so the plugin and its maker share one name. The listing is also marked "Anthropic verified". She enters FeatPaper as the maker and copies the label "Anthropic verified" exactly as it appears on the listing.